**Non-prose changes in an eval hill-climb**

Non-prose changes are edits to a Claude app that take the form of a concrete helper script, a code snippet or a worked example. They are legitimate proposals in the `/claude-api hillclimb` workflow, which iterates on an app against a fixed eval. The test for using one is whether it would guide the model better than another paragraph of instructions. When it would, the script, snippet or example gets written in place of the paragraph, unless the user objects.